# Questions about OAuth app settings in the Claude Compliance API feed

**Where does the feed show the redirect URIs that an OAuth app started with?**

The `platform_oauth_app_created` activity, returned by `GET /v1/compliance/activities`, has an optional `redirect_uris` array of strings. These are the URIs that users may be sent back to once they have authorized the app.

**Why is that array empty for one app?**

An app that uses Apple App Attest has an empty `redirect_uris` list.

**How can a reader tell whether the app is limited to a workspace?**

The creation record's `workspace_id` holds the tagged ID of the workspace that the app is scoped to. When the app has no workspace scope, the field is null or absent.

**How do later changes appear?**

They appear as `platform_oauth_app_updated` activities. The optional `updates` array holds entries with three parts: `type`, the OAuth app field that changed; `previous_value`, a string; and `current_value`, also a string. This Python filter picks out redirect and scope changes:

```python
watched = {"redirect_uris", "scopes"}
hits = [u for u in activity.get("updates") or [] if u["type"] in watched]
```

**Is `previous_value` an array when `type` is `redirect_uris`?**

No. Both `previous_value` and `current_value` are strings for every entry, although `redirect_uris` is an array on the creation activity.

**Which values can an entry's `type` take?**

There are fourteen. Grouped by name for easier reading, they are `name`, `display_name`, `homepage_uri`, `logo_uri` and `logo_image_sha256`; `redirect_uris`, `scopes`, `user_restrictions` and `client_federation_rule_id`; `status` and `verification_status`; `apple_ios_attestation_environment` and `apple_ios_bundles`; and `unspecified`.